**Q: I'm designing a tutoring app on the Claude API, and long sessions will hit compaction. What are my choices for what the conversation looks like afterward?**

You have two. Threshold compaction, a beta feature enabled with the `compact-2026-01-12` header and a `compact_20260112` edit, summarizes older context into a `compaction` block when input tokens reach your trigger.

The first choice is to carry on from that summary alone. You append each response's full content to your history, and the block travels with it.

The second choice is to place recent turns, word for word, after the summary. That suits a tutor where the student's last question and the previous answer should keep their exact wording. It takes more code: you set `pause_after_compaction`, then reinsert those turns after the `compaction` block.